Claude Code 1.0.28 started resizing images before uploading them, a change made to prevent API size limit errors. The same version of Anthropic's agentic coding tool for the terminal added `XDG_CONFIG_HOME` support to its configuration directory. Both items are listed in the changelog of the anthropics/claude-code repository on GitHub.